**What information comes in Claude's tool request?**

*I'm writing the code that dispatches tool calls from Claude Messages API responses. What can I count on finding in the block that asks for a tool?*

That block is called a ToolUse block, and it appears in the assistant message's `content` list when Claude decides to use a tool. It includes four things:

- An ID for tracking the tool call.
- The name of the function to call, such as `get_current_datetime`.
- Input parameters, formatted according to the JSON schema you supplied in the `tools` parameter.
- The type designation `"tool_use"`.

For a dispatcher, the type tells you that the block is a tool request, while the name and the input tell you what to run and with which parameters.